**Get IP Allowlist error codes**

The Claude API's beta Get IP Allowlist endpoint, `GET /v1/organizations/ip_allowlist`, has three error codes of its own, each given as the value of `error.details.error_code` in the response body:

- `organization_type_not_supported`, with HTTP status 400
- `ip_not_in_allowed_range`, with HTTP status 403, for a request from an outside or unknown address while the allowlist is enforced
- `sandbox_egress_restricted`, with HTTP status 403

The general HTTP errors of the Claude API can also be returned.